**Q: Capacity math check. Claude Enterprise MCP tunnel, two Kubernetes clusters plus one Docker Compose VM. Three tunnel clients per install, so nine max?**

Three is the total for the whole tunnel, not a per-install allowance. Add up the tunnel clients of every install that serves the tunnel, and the sum can't go above three.

The counting is simple: a pod deployed by the Helm chart is one tunnel client, and a Docker Compose host is one tunnel client. In your layout, the VM takes one, which leaves two for Kubernetes, so each cluster runs a single pod. You set the pod count per cluster with the Helm value `gateway.replicaCount`. It defaults to 2, so both clusters need it set to 1.